Claude for PowerPoint, which also goes by the name Claude in PowerPoint, is the version of Anthropic's Claude that works inside the PowerPoint app. It lets a person build a presentation and edit it without leaving PowerPoint. The user describes the slides they need, and Claude produces them in the same application where the presentation lives, so both building and editing happen in one place.